**Why a memory store's last-changed time ignores new memories**

Memories inside a Claude API memory store can change without the store's own last-changed time moving, because that time tracks the store rather than its contents. Four events do advance it: renaming the store, editing its `description`, altering its `metadata`, and archiving it. It is therefore not a signal of memory activity. On the beta `BetaManagedAgentsMemoryStore` object, this RFC 3339 timestamp is `updated_at`.